The cash-flow-snapshot skill, part of Anthropic's small-business plugin in the knowledge-work-plugins repository, devotes Step 5 of its workflow to flagging named risks. Claude is told to scan the 30/60/90-day forecast for two things: conditions that push the low-band estimate (the lower end of the forecast's confidence range) below zero, and conditions that create a liquidity crunch. Each risk found gets a one-line flag. The list is capped at the top 5 risks by severity, with the largest dollar impact placed first.